**Q: Blast Radius and deletes: what do I see for `rm`? For `git clean`?**

The Blast Radius mod for Claude Code measures these two kinds of deletion differently before asking you to Proceed or Cancel.

For `rm -r`, `rm -f` and `rm -rf`, it lists the files that would be deleted, with their count and total size. Globs (wildcard patterns) and `~` are expanded, so the list reflects the paths they resolve to.

For `git clean`, it shows the untracked paths that would be removed. The list comes from running `git clean -n` with the same flags as the held command.